**Q: I blanked out `API_BASE_URL` so my default would kick in, and now `claude mcp list` says `'url' is not a valid URL`. Empty means "use the default", right?**

Not in Claude Code's `.mcp.json`. A variable holding an empty string counts as set, and `${VAR:-default}` falls back only when the variable is unset. Take this value in an MCP server entry:

```json
"url": "${API_BASE_URL:-https://api.example.com}/mcp"
```

With `API_BASE_URL` set to an empty string, the reference expands to nothing and the whole URL is just `/mcp`, which produces the error you saw. Unset the variable instead of emptying it, and the URL resolves to `https://api.example.com/mcp`.